**Q: I only reconnect to my Claude Managed Agents event stream inside a `catch`. If the iterator ends cleanly, the session must be done, right?**

Not necessarily. The server can end a quiet stream with no error, so a clean end proves nothing about the session. Track whether you actually reached a terminal condition: a `session.status_terminated` event, or a `session.status_idle` event whose `stop_reason.type` isn't `requires_action`. If the stream throws or ends before either one, run the full reconnect again. In the TypeScript SDK, that means opening the stream with `client.beta.sessions.events.stream(session.id)`, reading history with `client.beta.sessions.events.list(session.id)`, and then consuming the live stream while deduping on event ID.